**Local key actions in the Auth and Info panes**

Clearing OAuth state, editing roots, and refreshing a Server Card each reuse a letter that does something else elsewhere in the MCP Inspector TUI, the Inspector's terminal client. With focus on the Auth pane, clearing OAuth state is `s`. With focus on the Info pane, editing roots is `e`. In those panes the letters stop acting as tab switches. Refreshing the card needs a connected server's Info pane in focus and uses `c`, whose Connect action applies to disconnected servers only.